**Getting onto EFS from an older retention arrangement with the Admin API**

An existing workspace can reach Enterprise Frontier Safeguards (beta) simply by having your bucket attached through the Admin API. Read the `message` if that attach fails: wording that the workspace can't move to your own storage tells you to take the other route, which is a newly created workspace that has the bucket attached from the start. This move-on-attach behavior applies to workspaces on Legacy Zero Data Retention (ZDR).